# Skill, hook or subagent? Choosing how to automate in Claude Code

Claude Code offers three ways to automate work, and they differ in what sets them going.

| Your situation | Feature | What starts it |
| --- | --- | --- |
| You keep retyping the same multi-step prompt | Skill | You type `/name` |
| Something should happen when Claude Code reaches an event | Hook | The event |
| The job is large enough to split up | Subagent | Often Claude, on its own |

**Choose a skill for a repeated prompt.** Put a `SKILL.md` file in `.claude/skills/<name>/` and it becomes a reusable prompt, available as the slash command `/name`. The rule of thumb is to make one the second time you catch yourself typing a multi-step prompt you have typed before. Asking Claude is the easiest route. Send "make me a /standup skill that summarizes what I worked on today from git log", then run `/standup` the next morning.

**Choose a hook for a reaction to an event.** A hook is a shell command that fires on a Claude Code event. If you are tired of watching a long task run, a `Stop` hook with a desktop notification tells you the moment it finishes. The request "add a Stop hook that sends a desktop notification when you finish" gets Claude to write the script and connect it.

**Rely on subagents for big jobs.** During multi-file refactors or broad searches of a codebase, Claude can spin up specialized subagents. They run in parallel and leave the main conversation uncluttered. Claude frequently does this unprompted, and you can also define custom subagents for workflows that you repeat.